**How to list your organization's Connectors with curl**

A Connector is a remote MCP server that an organization has added for its members. The Claude API's List Connectors endpoint, `GET /v1/organizations/connectors`, returns them with the most recently added first.

**1. Check eligibility.** The Connectors API is in beta and open to Claude Enterprise organizations only. It is not available to Claude Platform (Claude Console) organizations or to organizations with HIPAA readiness enabled.

**2. Get a key.** Use an Admin API key with the `read:connectors` or `read:org_audit` scope, or a Compliance Access Key with the `read:compliance_org_data` scope. The `read:compliance_org_data` scope is accepted only while the Compliance API is enabled. Store the key in `ANTHROPIC_API_KEY`.

**3. Send the request.**

```bash
curl https://api.anthropic.com/v1/organizations/connectors \
    -H 'anthropic-version: 2026-10-21' \
    -H 'anthropic-beta: ce-connectors-2026-09-16' \
    -H "Authorization: Bearer $ANTHROPIC_API_KEY"
```

The call carries three headers. `Authorization` passes the key as a bearer token, `anthropic-version` is set to `2026-10-21`, and `anthropic-beta` is set to `ce-connectors-2026-09-16`. The beta header is mandatory: leave it out and the API answers `404`, exactly as if the endpoint did not exist.

**4. Read the result.** A `200` response is a JSON object with two top-level fields. `data` is the array of connector objects, and `next_page` is a string token or null.

**5. Fetch further pages.** Copy the `next_page` value into the `page` query parameter of the following request. The token is an opaque cursor, so pass it back unchanged. The `limit` parameter sets the page size, which is 20 by default and 100 at most.